Step 6 closes the search order for eval-driven cost reduction on a Claude-powered app and deals with multi-model topologies, designs in which several models share a task. It admits them only behind a task-shape preflight, and the usual outcome is never. A candidate that gets through has to beat the model×effort frontier from Step 2, the results of single models at various effort levels. The test question is: "does this beat what the effort dial gives for free?"